**`AbovePrompt` render site in Claude Code**

`AbovePrompt` is the render site for the band, a strip directly above the Claude Code prompt input. On v2.1.323 or later, each mod that draws there gets its own row, and the rows stack from the top in the order mods run. A mod's JavaScript `ui.render` hook draws its row by returning a tree of elements such as `Text`, and draws nothing by returning `next(e)`.

```javascript
on('ui.render', { component: 'AbovePrompt' }, async ($, e) => {
  const { Text } = $.ui.resolve(e)
  return Text({ children: ['Hello from my mod'] })
})
```